Yesterday Amara, a litigation lawyer at an energy company, worked through the privilege and admission checks for a letter separately and wrote up the results. Today she wants to avoid repeating them, and she wants the file numbered as the third version. The `/demand-draft` command in the litigation-legal plugin of Anthropic's claude-for-legal repository has a flag for each need:

```
/demand-draft [slug] --skip-gate --version=3
```

`--skip-gate` bypasses the pre-draft checklist that otherwise runs before any drafting. It is available but logged, and the skill says to use it only when the checklist was run separately and documented, as hers was. `--version=N` drafts the letter as `draft-vN.docx`, so her command yields `draft-v3.docx`. Without that flag, the default is the next version number.